A tea shop's best-loved jasmine blend was sold out for three weeks, and the sales report shows nothing for those days. The owner worries that any forecast will read the blank stretch as customers losing interest. The `restock` skill in Anthropic's Small Business plugin names this case directly. It applies a rule from `inventory-planner`, the companion skill that computes how fast items sell and how much to reorder: an out-of-stock period is not zero demand. It is suppressed demand, since nothing was on the shelf to sell. The skill gives the reason plainly: treating that period as zero "under-orders the item forever." The handling of such distortions belongs to `inventory-planner`, and `restock` tells Claude not to redo that math.